Text written for Claude at a broad Claude Tag settings level is not overridden when a Slack channel sets its own text. Each level that provides some contributes, and the pieces are joined in order from the broadest level down. This additive behavior belongs to the `instructions` setting. In the Anthropic Terraform provider's `anthropic_beta_claude_tag_slack_channels` data source, `sources.instructions` lists every contributing level in the order its text is joined, and is empty when none contributes.